"What has to happen before my app can get into a call?" asks a freelance developer who is adding video meetings to an architectural walkthrough made in Unreal. He has sketched a button for entering a meeting but has not decided what runs ahead of it.

The Zoom plugin for Claude, found at `partner-built/zoom-plugin` in Anthropic's `knowledge-work-plugins` repository, covers this in its Unreal Lifecycle Workflow document. According to that guidance, two steps of a Zoom Meeting SDK integration come before the join/start flow. First, the plugin/wrapper is initialized during Unreal project startup. Second, the SDK itself is initialized and authenticated through the JWT/signature path. Joining or starting a meeting is the third step of the sequence.

For his walkthrough, that means wrapper initialization goes in project startup, SDK init and auth follow it, and the button's join or start logic comes after both.